**Q: `category: "permission_mode"` on a Claude Code safety event. Meaning?**

On Claude Code's OpenTelemetry event `claude_code.safety_event`, that value covered two situations. The first is `dontAsk` mode or plan mode being the check involved. The second is a prompt with no category, meaning one whose check no `category` value names, arising in a session that can't show prompts, as with `--permission-prompts none`.

Read `reason_code` and `reason_type` for the detail. A `reason_code` can look like `"mode:dontAsk"`, and `"mode"` is one of the possible `reason_type` values.

This applies to events from Claude Code v2.1.307 through v2.1.311. Starting with v2.1.312, Claude Code doesn't send the safety event at all, and the `tool_decision` event is where refused tool calls are tracked.